On Monday, the Owner of a publishing house's Claude Enterprise organization blocked outside accounts from linking work services. On Wednesday, an editor mentions that his work Google Calendar, which he linked to his personal Claude account last spring, is still connected. The Owner wonders whether the toggle failed.

Nothing failed. "Restrict verified-domain connectors to your enterprise" applies only to new connection attempts. It doesn't disconnect existing connections, and connections made before the setting was turned on stay connected. The editor's calendar link predates Monday's change, so it remains in place. What the setting blocks is a new attempt, from a Claude account outside the Enterprise organization, to connect a supported service using an email address on one of the verified domains. New connections of that kind are made from the organization's Claude account.